**Splitting connector use across Excel, Outlook, PowerPoint and Word**

Grouping Claude Enterprise connector analytics by `product` does not give each Office application its own `product` value, since Office Agent activity is labeled `office_agent`. To tell Excel use from Word use, look inside that row. The beta Get Connector Usage endpoint (`GET /v1/organizations/analytics/connectors`, which needs a `read:analytics` key) places the split in `office_metrics`, whose entries are `excel`, `outlook`, `powerpoint` and `word`. Word's figure, for example, is read at this path:

```
office_metrics.word.distinct_session_connector_used_count
```